A colleague on a listed network can restore your access when a Claude Platform or Claude Enterprise organization's IP allowlist (beta) rejects your address: an admin or owner adds it to the list, and in Claude Enterprise it has to be an owner or primary owner. You can also help yourself by moving onto a listed office network or VPN. Once connected, reload the page if no retry button is shown, and otherwise click **Try again**.